**Skipping the OAuth prompt for a tunneled MCP server (Claude Enterprise)**

*Can admins pre-connect everyone so that nobody sees a sign-in screen? Our server sits behind an MCP tunnel.*

Not with Enterprise Managed Auth. Its auto-connect doesn't work through a tunnel, so for an MCP server that is reached through a Claude Enterprise MCP tunnel, each member completes their own OAuth sign-in to that server.

Treat the individual sign-in as a step in onboarding, and tell members to expect it. One related planning detail: if the tunnel has a route for the OAuth authorization server, that route counts toward the tunnel's maximum of 100 routes like any other.